**How long will Claude's code sit waiting on my tool in programmatic tool calling, and what if my video render outlasts it?**

About 4 minutes. Within that time the code needs one final result. A running result (`status: "running"`) isn't accepted, because a call made by code can't be async; the Messages API rejects it with ``a `tool_result` for a call made by a program``.

A render that completes inside the wait is simple: send one final result when it's done. For a longer render, don't hold the reply back. Send one final result before the time runs out and write in it that the work continues. Claude can then collect the output through a later tool call, such as a call to a tool of yours that reports the render's status.